The organizer of an online auction house asks Mei, her developer, why bidders vanish from the embedded call. Did they give up while waiting, get removed, or simply see the host close the session?

In the Zoom Meeting SDK Web Client View, the `onUserLeave` event comes with reason codes that separate these cases. Mei subscribes with `ZoomMtg.inMeetingServiceListener`. The Zoom plugin's Client View skill gives nine codes:

```javascript
ZoomMtg.inMeetingServiceListener('onUserLeave', (data) => {
  console.log('User left:', data);
  // 0: OTHER
  // 1: HOST_ENDED_MEETING
  // 2: SELF_LEAVE_FROM_IN_MEETING
  // 3: SELF_LEAVE_FROM_WAITING_ROOM
  // 4: SELF_LEAVE_FROM_WAITING_FOR_HOST_START
  // 5: MEETING_TRANSFER
  // 6: KICK_OUT_FROM_MEETING
  // 7: KICK_OUT_FROM_WAITING_ROOM
  // 8: LEAVE_FROM_DISCLAIMER
});
```

Codes 3 and 4 mark people who left on their own while waiting, and 2 marks those who left from inside the meeting. Removals are 6 and 7, the host ending the meeting is 1, a transfer is 5, and leaving from the disclaimer is 8.